A hospitality group may one day end its contract with the firm building its booking app. Kwame, the group's contracts lawyer, wants to know whether the hotels keep the right to run the app afterward. He also has an order form and a side letter signed alongside the main agreement.

The `/ip-clause-review` skill in the ip-legal plugin of Anthropic's claude-for-legal repository has Claude check whether termination pulls the license back or whether a paid-up license survives. The skill treats either outcome as defensible. What matters is whether the result matches the parties' intent, so Kwame must compare the finding with what the deal was meant to do.

The same consistency step covers his extra documents. Claude is told to check whether the IP allocation is consistent between the agreement and any related SOW, order form or side letter, and to flag conflicts.